**Does each tool file become its own resource, like an agent does?**

*Also, one tool per file, or can I group them? I prefer YAML if that's allowed.*

Tool files aren't resources. When a path or glob appears under an agent's `tools`, `ant apply` in the `ant` CLI reads the YAML or JSON files it names and inserts their contents into the list at that position. A file can hold a single tool or a list of tools, so grouping and YAML both work:

```yaml
tools:
  - ./tools/ci.yaml
```

Placement matters. `ant apply` refuses to insert a file that it would also read as an agent, and a file directly inside `agents/` is read as one. Keep tool files in a subdirectory such as `agents/tools/`.